Every small wording fix in Rafael's Model Context Protocol (MCP) Working Group stalls because he messages each person individually and waits for a yes. Half of them never reply.

Lazy consensus removes that chase. It is the default decision method for Working Groups under SEP-2149 (MCP Group Governance and Charter Template, Final, created 2025-01-15). A proposal is announced with a clear deadline: at least 5 days for minor items, 10 days for significant ones. Silence is consent, so if nobody blocks by the deadline, the proposal is accepted.

Any WG Member, meaning a recognized sustained contributor to that group, may block with a documented objection. A bare "no" is not enough, because a block must propose alternatives or clear criteria for resolution.

Rafael posts his wording fix with a 5-day deadline and treats it as accepted if no block arrives.